Letting an MCP server supply skills as well as tools is the purpose of a beta that appeared in Anthropic's Claude changelog on November 24, 2026. The entry put it this way: "In beta, an MCP server can now bring its own skills." Those skills are delivered alongside the server's tools. Anthropic calls the feature Skills over MCP.